A power utility's outage-explainer bot calls Claude through the company's cloud provider. The developer wants a breakdown of its token use and plans to pull Anthropic's organization reports.

If the provider is Amazon Bedrock, Vertex AI or Microsoft Foundry, that plan needs checking first. The Usage and Cost Analytics page does not list traffic from those three platforms, so the reports can't be assumed to cover the bot.

The question to settle is whether the bot's traffic shows up in the usage reports of an organization for which the developer holds a credential. If it does, the Usage and Cost Analytics API can be used. Otherwise two data sources remain: the `usage` objects that the application has logged from its Claude responses, and the cloud platform's own billing view.